**Q: I administer our Microsoft 365 setup. My understanding is that the permissions we already have still apply when someone connects through Claude's Microsoft 365 plugin. Is that correct?**

That matches what the plugin's Claude marketplace listing says. Its wording is: "Make Microsoft 365 a native part of your Claude workflows while respecting all existing permissions and security controls." The listing makes two claims in that sentence. One is that Microsoft 365 becomes a native part of work done in Claude. The other is that the plugin respects all permissions and security controls already in place. The plugin in question gives access to SharePoint, OneDrive, Outlook, and Teams directly in Claude.